Interleaved thinking can produce a different answer from identical tool calls, as an invented inventory scenario illustrates. Asked whether product MUG-7 will sell out before a reorder lands, two approaches both call `get_record` for MUG-7 (stock 140; weekly sales 20, 35, 61) and then for supplier SUP-2 (lead time 2 weeks). The approach that thinks once says stock should last. The one using this Claude Platform feature, which allows thinking between tool calls, reasons that 2 weeks of such growth need more than 140 units and predicts a likely sell-out in the second week.